The headline of the final report in a `/claude-api hillclimb` run, the workflow that iteratively improves a Claude-powered app against a fixed eval, is a comparison on the held-out test set. It gives the test score at baseline, the test score at the winning round, a confidence interval for each, and the delta between them. Improvement on the train set, meaning the cases read while iterating, may appear as supporting detail, but the report does not present it as the claim.